**Q: What happens in Claude Science if a plugin needs an API key and I never entered one? Do I have to go digging through settings in the middle of my chat?**

No digging is needed. When Claude needs an API key for a site that a Claude Science plugin uses and you haven't saved one, a card appears under Claude's reply, and you can add the key from that card.

Saving the key in advance is also possible, through **Settings > Capabilities** and **Manage** next to **Credentials**. On Team and Enterprise plans, saving keys depends on an Owner having first turned on the **API keys for plugins** toggle in **Organization settings > Capabilities** and allowed the site there if it's waiting.